While preparing a vendor slide for an internal assistant, product manager Hannah writes "embeddings by Anthropic's Voyage AI" and lists a single API key. Both details need fixing. Voyage AI is a separate entity from Anthropic, and the judge in the Claude Cookbook guide "Retrieval augmented generation" (July 2, 2024), Claude 3.5 Sonnet, flagged the phrase "Anthropic's Voyage AI" as an error. The guide's setup uses the `anthropic` library for Claude and the `voyageai` library for embeddings, with API keys from both Anthropic and Voyage AI. If Hannah cites Voyage AI's voyage-code-2 model, two claims were recorded for it at that date: a 17% performance improvement, and state-of-the-art results on general-purpose corpora. Her slide should name Voyage AI as its own provider, list two keys, and date those claims to July 2024.